Each month, the owner of a language school opens three separate Google products to piece together one picture: how many people clicked through from search, where visitors came from, and what the ads cost against the sign-ups they produced. He wonders whether Claude could read those numbers for him.

According to the OpenRush listing in the Claude marketplace, it can when OpenRush is connected. The listing says that Claude connected to OpenRush can read the user's Google Search Console, Google Analytics and Google Ads. It names five kinds of data available this way: real clicks, sources, positions, spend and conversions. These figures come from the user's own Google accounts, so they describe the school's own site and campaigns. The listing presents this alongside OpenRush's competitor and keyword research, as part of tracking your own search traffic and ad spend.